Requests through a Claude Enterprise MCP tunnel can land on an old install or on its replacement whenever the two are connected at the same time, and the tunnel limits apply to both of them together. This overlap happens while you change the tunnel's certificate option, because that procedure replaces the running install with a second one that uses the new option. Plan capacity for the pair during that period.